The guest speaker for a university alumni talk has moved to another evening, and a second talk has been called off altogether. The staff member who maintains the alumni office's scheduling tool needs to look up the first event, change it, and remove the second one through code.

In the Zoom REST API, all three jobs use the same path, `/webinars/{webinarId}`, and the HTTP method decides what happens. The Zoom plugin's webinars reference, part of Anthropic's knowledge-work-plugins repository, lists them as follows:

```bash
GET /webinars/{webinarId}
PATCH /webinars/{webinarId}
DELETE /webinars/{webinarId}
```

`GET` retrieves an existing webinar, `PATCH` updates it, and `DELETE` deletes it. He sends `GET` and then `PATCH` with the rescheduled talk's webinar ID, and `DELETE` with the ID of the cancelled one. Viewing requires the `webinar:read` scope, while updating and deleting require `webinar:write`.